On a game studio's port to a new language, many agents are fixing failed tests at once, and each one starts its own slow rebuild. The tools engineer watching the build machine needs a way to stop the pile-up. Step 6 of Anthropic's code migration process for Claude Code, described in July 2026, handles this with a build daemon, which is the only process allowed to rebuild the binary. The fixer agents, whose job is to repair failing tests, only write patches. The daemon collects those patches into a batch, rebuilds once, re-runs the affected tests and feeds the results back. The reason for the arrangement is cost: rebuilding is the most expensive operation, and the daemon serializes it instead of letting multiple agents trigger it independently.